**Q: Swapping Claude Opus 4.8 for Claude Fable 5 should just be a model name change, right?**

Plan for more than that. Claude Fable 5 behaves differently from Claude Opus 4.8 in several ways, and those differences might require updates to your prompts or to your scaffolding, meaning the code, tools, and control flow wrapped around the model. One example is turn length: on hard tasks at higher effort settings, a single Claude Fable 5 request can run for many minutes.

The migration is also a good time for an audit. With a capability jump of this size, go through your instructions, tools, and guardrails one at a time and re-evaluate which of them are still needed.